Mid-conversation system messages are `role: "system"` entries in the `messages` array that add system instructions partway through a conversation with Claude. On Amazon Bedrock's `bedrock-runtime` endpoint, they work through the InvokeModel API, on select models only. Claude Sonnet 5 does not have the feature. With an unsupported model there are two ways forward: migrate to a model that supports it, or put the instructions in the top-level `system` field.